Claude in Amazon Bedrock and Claude Platform on AWS are two distinct routes to Claude through AWS, both announced in spring 2026. The first opened to every Amazon Bedrock customer on April 16, 2026, and is reached through the Messages API endpoint `/anthropic/v1/messages`. The second launched on May 11, 2026, and runs the Claude API on Anthropic-managed infrastructure, with AWS billing and IAM (Identity and Access Management) authentication.